**"I can't access that channel" after Claude already quoted it**

Claude in Slack sometimes surfaces material from a public channel and later reports "I can't access that channel." This usually doesn't mean permissions were altered. Searching a public channel requires no membership, whereas reading it directly requires an invitation, so the two kinds of access behave differently. If Claude Tag needs direct reads, go to that public channel, type `/invite @Claude`, and repeat the request in a new thread.